**Zoom MCP and Whiteboard MCP side by side**

Zoom hosts two Model Context Protocol (MCP) surfaces that the partner-built Zoom plugin for Claude, in the anthropics/knowledge-work-plugins GitHub repository, documents in its MCP architecture notes. One is called Zoom MCP and the other Whiteboard MCP. They share a host and a pattern of transports, and they differ in URL path and in scopes.

| | Zoom MCP | Whiteboard MCP |
|---|---|---|
| Streamable HTTP (recommended) | `https://mcp-us.zoom.us/mcp/zoom/streamable` | `https://mcp-us.zoom.us/mcp/whiteboard/streamable` |
| SSE (fallback) | `https://mcp-us.zoom.us/mcp/zoom/sse` | `https://mcp-us.zoom.us/mcp/whiteboard/sse` |
| Scopes currently exposed | seven | three |

For both servers, Streamable HTTP is the recommended transport and SSE is the one to fall back on. The URLs differ only in the segment after `/mcp/`, which is `zoom` for one server and `whiteboard` for the other.

Each surface advertises the scopes it supports through OAuth protected-resource metadata. For Zoom MCP, that metadata currently lists `ai_companion:read:search`, `meeting:read:assets`, `meeting:read:search`, `cloud_recording:read:content`, `cloud_recording:read:list_user_recordings`, `docs:write:import` and `docs:read:export`.

Whiteboard MCP's metadata is shorter. It currently lists `whiteboard:write:whiteboard`, `whiteboard:read:list_whiteboards` and `whiteboard:read:whiteboard`. No scope appears in both lists: all three Whiteboard scopes begin with `whiteboard:`, while the Zoom MCP scopes begin with `ai_companion:`, `meeting:`, `cloud_recording:` or `docs:`.

The plugin also treats the two servers separately in its own layout. Zoom MCP is the subject of the zoom-mcp skill, and Whiteboard MCP is covered by a dedicated whiteboard skill.